**Console or code? Where Claude API housekeeping tasks are done**

Some account tasks are done by a person in the Developer Console, Anthropic's web interface for the Claude API. Others are done by a program. The table sorts common tasks and dates each capability.

| Task | Where | Added |
|---|---|---|
| See when a key was last used and what it cost | Console, API keys page (**Last used at** and **Cost** columns) | December 4, 2024 |
| Reorder the key list | Console, API keys page (sort by any column) | December 4, 2024 |
| Break down usage or spending per key | Console, Usage and Cost pages (group by API key) | December 4, 2024 |
| Try a prompt that uses tools | Console Workbench | November 20, 2024 |
| Manage the organization's resources from a script | Admin API | November 21, 2024 |
| Identify the organization behind a request | `anthropic-organization-id` response header | February 10, 2025 |

The header in the last row was added to all API responses. It carries the organization ID associated with the API key used for that request, so a service can log it next to each call.

One task belongs in neither place: choosing between the Build and Scale plans. Anthropic deprecated both on October 8, 2024. They gave way to a standard feature suite, which had formerly been called Build, and additional features were made available through sales.